Before approving a new integration, a systems administrator at an insurance firm wants a precise list of what it lets Claude call. Her fraud colleagues have asked to connect a service that checks customer contact details, and she needs the exact names for her records.

The Trustfull connector for Claude provides five tools, listed on its Claude marketplace page:

```
get_product_fields_catalog
get_reason_codes_catalog
score_email
score_ip
score_phone
```

Three of them, `score_email`, `score_ip` and `score_phone`, match the three identifier types Trustfull works with: email addresses, IP addresses and phone numbers. The other two, `get_product_fields_catalog` and `get_reason_codes_catalog`, are catalog tools, and reason codes are among the things the connector lets users retrieve alongside risk signals. Trustfull itself is a fraud intelligence platform for detecting and investigating fraud.